**What structured outputs guarantee**

Structured outputs make Claude return guaranteed, schema-validated JSON in the Messages API. The response follows the schema that the developer supplies, and an `enum` in that schema limits a value to fixed options, apart from capitalization on Claude 5.5 and earlier models. One combination fails: on Claude 4.5 and earlier models, a request that sets `output_config.format` and also ends with a prefill (an `assistant` message placed last in `messages`) returns a 400 error.